**Continuing a Tres wallet import when nothing has been provided**

Wallet onboarding into Tres Finance needs wallet data to work on. Should there be neither an uploaded file nor any typed wallets, Claude prompts the user with two choices: upload a file, or enter the wallets with the manual table. That prompt is the recovery action specified by tres-wallets-upload, a skill that ships in the TRES Finance plugin for Claude Code.